A front-end developer on a patient-portal team has built numbered buttons under a results table. She needs to tell a FHIR server which slice of results to send, and she keeps getting confused about whether counting starts at zero or one.

According to the pagination reference in the fhir-developer skill of Anthropic's Claude for Healthcare plugin, there are two parameters, and they count differently. `_offset` is a starting index that is 0-based, with a default of 0. `_page` is an alternative to offset that gives a 1-based page number, with a default of 1. The first batch therefore corresponds to `_offset=0` or `_page=1`. With ten results per page, set by `_count=10`, the reference's example reaches the second batch by starting at index 10:

```
https://fhir.example.org/Patient?name=Smith&_count=10&_offset=10
```